**Q: I run operations at a wealth management firm and my team is nervous about AI agents. Do we need some special rollout playbook?**

Anthropic's article "Building AI agents for financial services" (October 30, 2025) points to something you already have. It says an organization already has change management processes for new systems and should apply them to agents.

Staff need to understand three things: how the agents work, when to trust their recommendations, and how to escalate concerns. The article also addresses the message itself, advising leaders to frame the conversation around enhancement rather than replacement. In its view, the most successful implementations emphasize how AI enhances human capabilities.